**When an IP-based access level doesn't let Claude Tag into Google Cloud**

A team might put Anthropic's outbound IP addresses into an IP-based access level and find that Claude Tag's requests through a BigQuery connection still aren't admitted. In a Google Cloud project that uses VPC Service Controls, this is the expected behavior, and it holds for requests made through a Google Cloud identity too. What admits those requests is ingress rules written for the BigQuery connection or the Google Cloud identity.